**I have a thread ID from a multiagent session. How do I get that thread's events, both as a list and as a live feed?**

Claude Managed Agents (beta) has a separate endpoint for each. `GET /v1/sessions/{sid}/threads/{tid}/events` lists the events of one thread, and `GET /v1/sessions/{sid}/threads/{tid}/stream` streams them. The streaming path ends in `/stream` directly after the thread ID, even though the SDK groups both methods under `events`. In the Python SDK:

```python
client.beta.sessions.threads.events.list(thread_id, session_id=session_id)
client.beta.sessions.threads.events.stream(thread_id, session_id=session_id)
```

Both calls need the session ID as well as the thread ID. They are useful because the session-level stream shows only a condensed view of subagent activity and leaves out some subagent tool calls.